YouTube, X, LinkedIn and Twitch are four of the 30+ platforms that one Claude marketplace plugin says it can reach. A user who wants to put a live stream on the calendar, go live with it, or manage it across those services can do so from inside Claude, by the listing's own account. The plugin that makes this claim is Restream.